**Q: What handling rules come with Anthropic's ZDR eligibility list? I was going to drop it in our company-wide shared drive.**

Keep it off that drive. The list, which platforms use to check which of their customers qualify for zero data retention (ZDR), is confidential under your Agreement with Anthropic. Checking eligibility is its only permitted use, and it may be shared only with the people in your organization who need to see it for that work.

The comparison happens on your own systems. You match each customer's domain and legal name against the list with your own tools or with the matching script from your account team. Your customers' names aren't sent to Anthropic for this check.